Suppose a Claude for Enterprise customer creates a second organization under its existing account and starts using Claude Code there. The new organization does not inherit the first one's arrangement under which Anthropic stores no prompts or responses. Zero Data Retention (ZDR), as that arrangement is called, is switched on one organization at a time, so the customer has to ask its Anthropic account team to enable it for the second organization.